**Any quick prompt fixes for PDF questions, without touching the files?**

*Can't edit the documents themselves. Only the request I send to the Claude API.*

Two changes live entirely in the request. First, order the content so the PDF comes before your text. Second, when you mention a page, use its logical page number, meaning the number a PDF viewer displays. In Python, a user message's `content` that follows both practices looks like this:

```python
[
    {
        "type": "document",
        "source": {"type": "base64", "media_type": "application/pdf", "data": pdf_data},
    },
    {"type": "text", "text": "Summarize the table on page 12."},
]
```

Here `pdf_data` is the base64-encoded PDF, and 12 is the number the viewer shows for that page.